**Can Claude look things up on the internet, or does it only know what it was trained on?**

Claude can look things up. It includes a built-in web search tool, covered in the Claude Academy course "Claude with Google Cloud's Vertex AI", that lets Claude search the internet while it works on a user's question. The tool serves two kinds of need. One is current information, such as the latest developments in quantum computing. The other is specialized information that a question calls for. If your server sends Claude a question about recent quantum computing work with the tool enabled, Claude can search the web and build its answer from the results it finds. You turn the tool on by supplying a short schema in the request's tools list.